Removing every Plugin from a Claude Tag Bundle through Anthropic's beta organization API takes either null or an empty list, while leaving the field out keeps the Bundle as it was. A list that is supplied becomes the Bundle's entire set of Plugins rather than being added to it. The field that controls this is `plugin_ids`, in the Update Bundle Plugins request (`POST /v1/organizations/claude_tag/bundles/{bundle_id}/plugins`).